On an aging server at a community radio station, a script will ask Claude for show intros through Amazon Bedrock, and the developer was about to code AWS request signing herself. cURL does that for the `bedrock-runtime` endpoint with three options, using credentials held in environment variables:

```bash
curl https://bedrock-runtime.us-west-2.amazonaws.com/model/global.anthropic.claude-opus-5-5/invoke \
  --aws-sigv4 "aws:amz:us-west-2:bedrock" \
  -u "$AWS_ACCESS_KEY_ID:$AWS_SECRET_ACCESS_KEY" \
  -H "x-amz-security-token: $AWS_SESSION_TOKEN" \
  -H "content-type: application/json" \
  -d '{
    "anthropic_version": "bedrock-2023-05-31",
    "max_tokens": 1024,
    "messages": [{"role": "user", "content": "Introduce tonight'\''s jazz hour."}]
  }'
```

`--aws-sigv4` names the region and service, `-u` supplies the key pair, and the `x-amz-security-token` header carries the session token. The server's age matters for some models. The ID for Claude Opus 5.5 above has no colon, but Claude Haiku 4.5's `anthropic.claude-haiku-4-5-20251001-v1:0` does. A model ID containing a colon calls for cURL 8.9.0 or later, which signs that path correctly.